After a game-localization agent began pruning its history, its consultations with a stronger model got more expensive.

The agent combines context editing with the Claude API's beta advisor tool (type `advisor_20260301`, header `advisor-tool-2026-03-01`), through which an executor model consults an advisor model. With `caching` set on the tool definition, the advisor's transcript is cached across calls. A `clear_thinking` edit whose `keep` value is anything but `"all"` shifts that transcript every turn and causes cache misses. Cost rises, while advice quality stays the same. Setting `keep: "all"` fixes it.

Defaults matter when thinking is on without explicit configuration: Opus models before Claude Opus 4.5, Sonnet models before Claude Sonnet 4.6, and Haiku models through Claude Haiku 4.5 use `keep: {type: "thinking_turns", value: 1}`, which triggers the misses.

The other pruning option has its own limit: `clear_tool_uses` is not fully compatible with advisor tool blocks.